**`agent`, `environment_id` and `vault_ids` on a deployment**

The `agent`, `environment_id` and `vault_ids` fields of a Claude Managed Agents (beta) deployment object point to the resources that the deployment uses. `agent` is an object with an `id` prefixed `agent_`, `type: "agent"` and a `version` number. `environment_id` holds an ID prefixed `env_`, and `vault_ids` is an array of IDs prefixed `vlt_`.

```json
{
  "agent": {"id": "agent_011CZkYpogX7uDKUyvBTophP", "type": "agent", "version": 1},
  "environment_id": "env_011CZkZ9X2dpNyB7HsEFoRfW",
  "vault_ids": ["vlt_011CZkZDLs7fYzm1hXNPeRjv"]
}
```